A copy of `sec-default`, the Claude Code security mod, that is loaded from a folder should have its first four hooks deleted: `state.set`, `turn.step`, `tool.run` and `!ui.resolve`. In the built-in copy they refuse new work while a required mod is stopped, but under any other name they stop nothing. They also never read as absent there, so nearly every event, each model request included, passes through the copy, and other plugins' `$.vcs.diff` gives no patches.